# Review: a teammate's cheat sheet for Claude Code vim mode

A teammate submitted this key list for Claude Code's vim editor mode (enabled in `/config` → Editor mode). NORMAL mode is the command mode, and visual mode acts on a selection started with `v` or `V`.

```text
1  dt{char}  delete through {char}
2  D         delete line
3  s         clear line and insert
4  Y         yank to end of line
5  P         paste after cursor
6  u         always undo
```

**Line 1.** `dt{char}` deletes up to the next occurrence on the current line. `df{char}` includes the character.

**Line 2.** `D` deletes to end of line, and `dd` deletes the line. Please add `x` (character), `dw`/`de`/`db` (word, to end, back), `dj`/`dk` (current line plus the one below or above), and `dgg`/`dG` (current line to first or last line).

**Line 3.** That describes `S`. Lowercase `s` deletes the character under the cursor and enters INSERT mode. Add `cc` (change line), `C` (change to end of line), `cw`/`ce`/`cb`, and `r{char}`, which replaces the character under the cursor.

**Line 4.** `Y` yanks (copies) the line, the same as `yy`. Word-level yanks are `yw`/`ye`/`yb`.

**Line 5.** `p` pastes after the cursor and `P` before it. In visual mode, both replace the selection with register contents.

**Line 6.** `u` undoes in NORMAL mode but lowercases a visual selection. There, `U` uppercases and `~` toggles case.

**Missing from NORMAL mode:** `>>` indents, `<<` dedents, `J` joins lines, and `.` repeats the last change.

**Missing from visual mode:** `d`/`x` delete, `y` yanks, `c`/`s` change, `r{char}` replaces every selected character, `>`/`<` indent or dedent lines, `J` joins them, `o` swaps cursor and anchor, and `iw`, `aw` or `i"` select a text object.